**Custom `git` wrapper requirements on the self-hosted runner**

A custom `git` wrapper on a Claude Code self-hosted runner faced new requirements in version 2.1.348, released December 15, 2026 as a breaking change. To serve git reads made without workspace trust, the wrapper had to allow `--exec-path`, `rev-parse` and `config`. It also had to pass on `PATH` and the `GIT_*` variables.